How can you tell which thinking blocks were discarded after you edited an earlier turn? On Claude Sonnet 5.6, a request with the `thinking-binding-controls-2026-08-01` beta header and `prefix_mismatch_behavior: "drop_block"` lets the API drop every block that fails the prefix check, the test that nothing ahead of the block has changed. The response then lists those blocks in a top-level array named `input_transformations`. SDK spellings differ: C# and Go expose `InputTransformations`, and Java and PHP expose `inputTransformations`. Because dropping can raise output tokens, this setting is only a stopgap.